**Finance wants to know how much of each cost code's total came from projects specifically. Can one request tell me?**

Yes, add a second dimension. In your Usage and Cost Analytics API cost request, keep grouping by the tag and also group by `claude_project_id`. With the Python SDK's `client.beta.organization.analytics.cost.list`, that looks like:

```python
group_by=["tags.claude_apps[cost_code]", "claude_project_id"]
```

Then, for each tag value, sum the rows that have a project ID. That sum is the share of the value's cost that comes from claude.ai projects. Use your own tag key for `cost_code`, and check the limits on grouping by `tags.claude_apps` before adding the dimension. Reports covering chat and session tags are in beta for eligible Claude Enterprise organizations.